**Exit code `1` of the MCP Inspector CLI**

Exit code `1` covers two cases: the MCP Inspector CLI refused the command line, or something unexpected broke. The `code` field of the JSON envelope on stderr separates them. `usage` marks a refused command, caused by a malformed or wrongly typed `--tool-arg`, invalid JSON, a missing, unknown or conflicting flag, or an unsupported URL scheme. `error` marks the unexpected failure. A refusal with a more specific code keeps it, such as `store_unavailable` for an unreadable secret store or `events_unsupported`.